The "Levers skipped" part of a Claude API cost-optimization report (`/claude-api cost-optimize`) lists every lever that was passed over and explains why. Its scope includes levers dropped for platform availability, that is, ones not offered on the platform the project runs on. These sit beside levers skipped for other reasons, such as tool search where schemas are under roughly 10K tokens. The record keeps the next person from arguing those choices again.